Moving a Claude API call in Java from `client.messages()` to `client.beta().messages()` also requires a change at the top of the file. The Anthropic Java SDK gives each path its own request parameters class, and the beta one isn't marked by a `Beta` prefix the way `BetaMessage` is. Both are called `MessageCreateParams`, and only the package tells them apart. Going back to the non-beta path reverses the swap shown here.

```java
// before, for client.messages():
// import com.anthropic.models.messages.MessageCreateParams;

// after, for client.beta().messages():
import com.anthropic.models.beta.messages.MessageCreateParams;
```